**Walkthrough: the INC-2019 sample thread in Anthropic's oncall-kit**

Anthropic's oncall-kit repository on GitHub contains a file at `test-fixtures/corpus/threads/INC-2019.md`. Its heading reads "INC-2019 — 2026-06-15 (FICTIONAL — test fixture)". The incident never happened: the engineer, the date and the technical details are sample data written in the form of a chat thread from an incident channel.

The invented thread runs through five stages.

1. **Alert.** A bot account, alerts-bot, posts at 02:45 on 2026-06-15 that the alert `mq-stall` is firing and points readers to the #ci-alerts channel. The fictional on-call engineer, Priya Shah, replies "on it."
2. **Investigation.** She looks at the `mq.depth` panel and searches the coordinator's logs:

```
grep 'lease\|lock' coordinator.log
```

   She also checks the releases feed to see whether a deploy touched the coordinator in the window.
3. **Root cause.** She names it as "stall: lock contention" and refers to the pattern of another incident, INC-2012.
4. **Fix.** The remedy she records is to restart the coordinator.
5. **Resolution.** In a message stamped +23m, she reports that metrics are back to baseline and resolves the incident.

Because the file is a test fixture, these stages show the shape of an on-call response and are not a record of a real outage at Anthropic or anywhere else.